**.docx and .xlsx handling in the Claude Messages API**

.docx and .xlsx are file types that the `document` content block of the Claude Messages API does not support. The standard workaround for both is conversion to plain text, with the resulting text written straight into the message. One case is treated differently. A .docx file containing images should be turned into a PDF first, which brings in the built-in image parsing of Claude's PDF support and makes citations from the PDF available.